Programmatic use of Anthropic's legal plugins runs through cookbooks that deploy as Managed Agents in the Claude Platform, and only four of the 12 practice-area plugins were offered that way in the legal industry release: Product Legal, Litigation Legal, Corporate Legal and Commercial Legal. One-click installation in Claude Code or Claude Cowork applies to the whole set. Teams customize the skills by adding their own playbooks and precedents.